On Amazon Bedrock, the transparency controls to consult are the ones that Amazon Bedrock offers, and the same rule holds for Claude Models on Google Cloud (Google managed). Both are operated by partners, so Claude usage there produces no `anthropic_access` activities, the events that record an Anthropic employee viewing covered content. Those events belong to Access Transparency, which does not cover these two platforms.